**Two surprises in a retry loop**

A wedding-speech writer on claude-opus-5 sends one-off prompts that read nothing from the cache. One speech is refused halfway and returns a token. The retry on a second model finishes the speech, but no credit appears. Another retry is itself refused, and the code gives up.

Both results fit fallback credit on Claude Platform (beta, header `fallback-credit-2026-07-01`). A refusal can return `stop_details.fallback_credit_token` when the request read tokens from the cache or produced output that another model can continue. A token that comes from partial output alone lets the retry continue the response and credits nothing, so the developer shouldn't count it as savings.

For the second case, a retry that is refused too can return a new token. The loop should check `stop_details.fallback_credit_token` on the retry's response as well as on the first one.